Creating battlecards, comparing messaging, analyzing content gaps, working on positioning and following a methodology for competitive research all fall under one skill in Anthropic's Marketing plugin, `competitive-analysis`. Work on how a brand itself sounds is handled elsewhere: enforcing a style guide, managing terminology, adapting tone, and documenting the voice and its attributes come under the skill `brand-voice`.